**`--disable-slash-commands` (Claude Code CLI)**

`--disable-slash-commands` disables all skills and commands for a Claude Code session. Although the name mentions only slash commands, skills are covered as well. The effect is scoped to the session that the flag starts, and the flag appears on the command line without a value:

```bash
claude --disable-slash-commands
```